**How do I point web search at my listed sites?**

*My cloud environment is on `limited` networking and I've already put my documentation sites in `allowed_hosts`. Is there a second setting that makes the search tool actually search those sites?*

Yes: `allowed_domains`. Claude Managed Agents (beta) has two lists at work here. The environment's `allowed_hosts` names hosts that can be reached, and with `limited` networking it applies to `web_search` and `web_fetch` as well as the sandbox. The `web_search` tool has its own `allowed_domains` setting, and naming the sites there too makes `web_search` search them.

Keep the sites in both places, since `allowed_domains` is an addition to `allowed_hosts`. The spelling differs in some SDKs: `allowedDomains` in Java and PHP, `AllowedDomains` in C# and Go.